# Questions about the Claude Academy tutorial on trusting AI

**Which Claude Academy tutorial suits someone who wonders how far to rely on an AI's answers?**
The one titled "Can you trust what AI tells you?" addresses that concern. It deals with the amount of trust to place in the answers an AI gives.

**What format is it, and how long does it take?**
It is a video, and its length is 5 minutes.

**Does it give a verdict on whether AI can be trusted?**
It does not settle on a plain "yes" or a plain "no". Viewers are asked to replace that either-or framing with a more nuanced version of the question.

**How does it make the nuanced version concrete?**
A visit to the doctor serves as the comparison. Advice to eat more carrots is something you wouldn't challenge, while surgery is something you'd probably take to another doctor for a second opinion first. The video says that trust in AI works the same way.

**Which failures does it cover?**
Hallucination and sycophancy are the two it names, presented as the two ways in which an AI's answers go wrong.

**What does a viewer learn to do?**
The practical skill it teaches is setting your own level of scrutiny, meaning that you decide how closely to examine what an AI has told you.